Email is the channel that Anthropic said it uses to reach anyone affected by a model retirement set for November 30, 2026 on the Claude API. The commitment appeared in a changelog entry dated September 30, 2026, so those affected receive a message from Anthropic in addition to the public post. The model being retired, and the subject of that deprecation entry, is Claude Sonnet 4.5.